**I share one settings file between my MacBook and a Linux build box. Can I count on glob patterns in the Claude Code sandbox paths behaving the same on both?**

No. The path lists under `sandbox.filesystem`, which control where sandboxed commands can read and write, accept the wildcards `*`, `?`, and `**` on macOS. Linux and WSL2 honor them in fewer places. There, the write lists (`allowWrite`, `denyWrite`, and `ask` for writes) understand only a trailing `/**`. The read lists (`denyRead`, `allowRead`, and `ask` for reads) accept a trailing `/**` too, plus other wildcards once they come after the first directory name of the entry's full path. Check each pattern against those Linux rules before you rely on it there.